**Why text remains in or disappears from the Outlook Instructions field**

In Claude for Outlook, a draft preferences summary can stay in the Instructions field after a cleanup. That happens when someone edited its marker lines or opening words, or inserted a line between them; otherwise the summary is taken out. The writing-style note added by versions from April 13 to 17, 2026 is handled differently: the note goes, and any other text between its marker lines goes with it. Both rules belong to the "Writing style" setting named "Delete what Claude has learned about my writing".